**What does that long `system:serviceaccount:...` string mean when setting up AKS access to Claude?**

It names one Kubernetes service account, namespace first and name second. You pass it as the subject of the federated credential, the object that makes your user-assigned managed identity trust the Azure Kubernetes Service (AKS) cluster's OpenID Connect issuer:

```bash
az identity federated-credential create \
  --resource-group <RESOURCE_GROUP> \
  --identity-name claude-inference-identity \
  --name claude-inference-aks \
  --issuer "$AKS_OIDC_ISSUER" \
  --subject system:serviceaccount:inference:claude-inference \
  --audience api://AzureADTokenExchange
```

Here the trusted account is `claude-inference` in the `inference` namespace, and the trust covers that specific service account. `$AKS_OIDC_ISSUER` holds the cluster's issuer URL. This trust lets the pod redeem its projected token for the Microsoft Entra token it then presents to Anthropic through Workload Identity Federation.